**Troubleshooting: "I can't find the lesson I need" in "Claude with Amazon Bedrock"**

The Claude Academy course "Claude with Amazon Bedrock" groups lessons by subject. Past the course introduction and the overview of Claude models, the groups are the API, prompt evaluations, prompt engineering, tool use, Retrieval Augmented Generation, features of Claude, the Model Context Protocol and agents. These entries cover topics that learners may look for in the wrong group.

**Looking for prompt caching under "Prompt engineering".** Caching is taught in "Features of Claude", in one lesson on prompt caching and another on its rules. "Prompt engineering" is about writing prompts: being clear and direct, being specific, structuring with XML tags and providing examples.

**Looking for PDFs, images or citations under "Tool use".** PDF support, image support and citations are all in "Features of Claude", next to extended thinking.

**Finding only one structured data lesson.** There are two. "Structured data" is in the API part, and "Structured data with tools" is in "Tool use", where it sits between batch tool use and flexible tool extraction. Multi-turn conversations likewise appear in the API part and again, with tools, in "Tool use".

**Unsure where the tool-calling steps are explained.** "Tool use" takes them in sequence: tool functions, JSON Schema for tools, handling tool use responses, running tool functions and sending tool results. Adding multiple tools comes later in that part, and the text editor tool is its last lesson before the quiz.